Skiers ask a resort's chat assistant which lifts are open, and Claude looks up the answer through the resort's own functions. The developer wants to control each round by hand and needs to know what to send back after a lookup.

On the Claude Messages API, a `stop_reason` of `tool_use` means Claude is calling a tool. Two messages are then appended, in order: an `assistant` message holding `response.content`, and a `user` message holding the tool results. Every request passes the same `tools`. In Python, with `execute_tools` as the application's own function:

```python
messages = [{"role": "user", "content": user_query}]

while True:
    response = client.messages.create(
        model="claude-opus-5-6",
        max_tokens=1024,
        messages=messages,
        tools=tools,
    )
    if response.stop_reason != "tool_use":
        break
    tool_results = execute_tools(response.content)
    messages.append({"role": "assistant", "content": response.content})
    messages.append({"role": "user", "content": tool_results})
```

This basic loop does not support async tools, because a tool call can still be running when it exits.